**Must I code the second attempt myself after a refusal?**

*I assumed that trying another model when Claude declines is entirely my application's job. Is client code the only route on the Claude API?*

It's one of two. A refused request can be retried on a fallback model, meaning a different model that receives the request, either server-side or in your own client.

A refusal shows up as `stop_reason: "refusal"` in the body of a successful Messages API response, not as a 4xx or 5xx error, so an exception handler for HTTP errors won't see it. Check the stop reason, read `stop_details`, and retry on the fallback model. If the request enables Resumable Messages (beta), follow that feature's steps for `refusal` instead.